**`MCP_AUTO_OPEN_ENABLED` (MCP Inspector)**

`MCP_AUTO_OPEN_ENABLED` controls whether the MCP Inspector opens a browser automatically. The web client, the CLI and the experimental `mcpdo` connection client read it, while the TUI does not. A value of `false` means a browser is never opened. In the CLI, `true` forces auto-open and allows interactive OAuth to run without a TTY, and leaving it unset opens a browser only on a TTY. In the web client, leaving it unset opens the UI at launch.